# Review comments: an inventory agent with 45 strict tools on Claude Sonnet 5.6

This Python change moves an agent from Claude Sonnet 5.5 to Claude Sonnet 5.6 and marks all 45 of its user-defined tools `strict: true`, which turns on strict tool use.

```python
client.messages.create(
    model="claude-sonnet-5-6",
    max_tokens=16000,
    tools=[{**tool, "strict": True} for tool in tools],
    tool_choice={"type": "auto"},
    messages=messages,
)
```

**Tool count: approved.** Claude 5.5 and earlier models allow 20 strict tools in a request, and Claude Sonnet 5.6 allows 256. Its requests are also free of the limits on optional and union-type parameters. The other JSON Schema limitations remain, and `strict: true` belongs only on tools that need it.

**Schema keyword: change requested.** One property reads:

```json
{ "type": "string", "nullable": true }
```

`nullable` isn't part of JSON Schema. With strict tools or structured outputs, Claude Sonnet 5.6 returns a 400 error for most such keywords. Rewrite the property this way, and strip any other nonstandard keywords:

```json
{ "anyOf": [{ "type": "string" }, { "type": "null" }] }
```

**Deployment: question.** Which conversations receive the corrected schema? Changing a tool's schema in a running conversation counts as an edit to earlier turns, and Claude Sonnet 5.6 returns an error for edits by default.

**Follow-up ticket: close it.** The description proposes adding the advisor tool (beta) later and saving its advice in the inventory notes. Claude Sonnet 5.6 returns advice encrypted, inside an `advisor_redacted_result` block that our code can't read, so there would be no text to save.